A week after moving his work to his school's Claude Team organization, a chemistry teacher named Felix notices that his old account still opens. He starts planning a family vacation in it and thinks about buying more credits there.

Felix subscribed through the Apple App Store, and for such Pro, Max, or Ultra subscribers the personal Claude account closes a few weeks after the move. It is then deleted per Anthropic's data retention practices. Two things matter in the weeks between. Chats started in the personal account before it closes usually move to the organization too, and the organization can access them, so the vacation chat would probably end up in the school's workspace. Credits bought after the move aren't refunded, which makes a top-up at this point money he can't get back.